**Q: My agent on Claude Opus 5.6 keeps stopping halfway. Yesterday it quit because a different agent left a note saying "careful with this folder." Is my harness broken?**

Probably not. In agentic tasks, Claude Opus 5.6 can be more cautious than the job calls for, and this shows up in two typical ways. The model might pause over a minor side effect, or it might read another agent's warning as a binding rule and leave the work unfinished. Your case matches the second pattern. For applications that call the Claude API directly, the suggested remedy is added text at the end of the system prompt that tells the model when to continue, when to check in, and when a user's permission is enough.